# Design Note: Conversation Storage for a Long-Running Claude Agent

**Context.** Our agent calls the Claude API over many turns and is migrating from an earlier Claude generation to a current model with preserved thinking. The existing history layer strips thinking blocks (the portions of an assistant turn that hold Claude's thinking), rewrites the system prompt when the task changes, and replaces old turns with short summaries. It also sometimes ends the message list with a partly written assistant turn to steer the reply, a technique called prefill.

**Decision 1: history is append-only.** Each assistant turn is stored and sent back exactly as the API returned it. Thinking blocks stay in place and are not modified.

**Decision 2: earlier content is frozen.** We will no longer edit past messages, regenerate the system prompt or tool list, or compress old turns in place. For models with preserved thinking, any one of those changes renders all subsequent thinking blocks invalid, and the API can reject the request with a 400 error.

**Decision 3: use the platform's mechanisms for change.** The needs behind the old edits remain, so we meet them differently. When the agent needs new instructions partway through, it sends a mid-conversation system message and leaves the original system prompt alone. For growing context, we rely on server-side context management in place of our client-side summarizer.

**Decision 4: remove prefill.** Support for a prefilled response on the last assistant turn ended with Claude 4.6 models and Claude Mythos Preview. The code path that appends a partial assistant turn is deleted, and each call site moves to an alternative.

**Consequence.** The history layer shrinks to one write operation, which adds new turns at the end of the list.